**Following a tool call through self-hosted Claude Managed Agents on Kubernetes**

When an agent in self-hosted Claude Managed Agents runs a shell command, several pieces of the cluster have already been set up to carry it. Tracing the path shows what each install step contributes.

The server side comes first. The `cma-server` Helm chart applies the database schema and starts two servers, fronted by a Service, in the `cma-server` namespace. Installing that chart also creates an environment called `default` and writes the environment's key into the Secret `cma-environment`, which sits in the other namespace, `cma`. The log of the job confirms it:

```bash
kubectl -n cma-server logs job/cma-server-environment-default
```

The output is one line that starts `filled Secret cma/cma-environment`.

Work then moves to the `cma` namespace, home of the `cma-sandboxes` chart. Its dispatcher obtains work by polling the server. Each session gets its own sandbox pod from the dispatcher, and inside that pod a worker executes the agent's shell and file tools.

The sandboxes trust the dispatcher through a certificate that you create with `openssl req -x509`. It uses an EC P-384 key, lasts 825 days, and lists `cma-dispatcher.cma.svc` and `cma-dispatcher.cma.svc.cluster.local` as subject alternative names. The Secret `cma-dispatcher-tls` and the ConfigMap `cma-dispatcher-ca` hold it.

Finally, the command may open a network connection. In the standard Google Kubernetes Engine install, sandboxes can reach the public internet, so sandbox code can send out any data it can read. It could also reach the cluster's API endpoint, which usually has a public address. The sandboxes chart's values block the endpoint when they list its address:

```yaml
egress:
  mode: publicInternet
  clusterCIDRs:
    - 203.0.113.10/32   # the cluster's API endpoint
```